People join and leave the customer support team at Noor's retail company every month, and she hoped to tie Claude's ability to send mail to the team's group so that membership changes would handle everything.

Per-user write grants for the remote Microsoft 365 connector in Claude Desktop on 3P don't work that way. A grant is the consent Microsoft Entra records for one person's write scopes, such as `Mail.Send`, after those scopes have been revoked for the tenant. Each grant covers one user and can't target a group. Noor therefore uses a script to change who has write actions. It creates a grant when a user gains them, with `07c030f6-5743-41b7-ba00-0a6e85f37c17` as the client application and Microsoft Graph as the resource, and it deletes the grant with Microsoft Graph or PowerShell when the user loses them. Creating these grants requires at least the Cloud Application Administrator role.